Skills first, then the Salesforce CLI, then Salesforce MCP: this three-step sequence determines how a capability is resolved when Claude Code is helping in a Salesforce DX project. The command line ranks behind skills, and MCP ranks behind both. The plugin whose Claude marketplace listing sets out this tiered resolution is Salesforce Development.